**Q: Confused. Claude Opus 5.5 supports fast mode, yet my `claude-opus-5-5` deployment on Microsoft Foundry errors when I send `speed: "fast"`. Is this a bug?**

That error is expected. On Claude in Microsoft Foundry, the deployment determines the speed, and it refuses any `speed` value it doesn't itself support. What the underlying model can do elsewhere doesn't override this. Claude Opus 5.5 does have fast mode (higher output tokens per second at premium pricing), but a `claude-opus-5-5` deployment still rejects `"fast"`.

The fix is to send the request to a deployment of `claude-opus-5-5-fast`, the dedicated fast mode model ID for Claude Opus 5.5 on Foundry, and to drop the `speed` field from the request.